Six weeks ago, a product manager began joining discussions of the Model Context Protocol (MCP) Governance Working Group, and he has reviewed two drafts since then. He would like to be listed as a member and asks what remains.

The group follows the standard working group model, with four requirements for becoming a WG Member:

- sustained participation over 3 months
- meaningful contributions, which for this group means governance doc drafting, reviews, or discussion facilitation
- nomination by an existing WG Member or Lead
- no objections from Leads, Core Maintainers or Lead Maintainers within 7 days

His reviews are the right type of contribution, but six weeks falls short of the participation period. He keeps contributing until he has 3 months behind him, needs a current member or Lead to nominate him, and then waits out the 7-day objection window.